# Worked example: listing a Claude connector with a subdomain for each customer

A software vendor runs its remote MCP server at a separate address for each customer, such as `https://acme.mcp.example.com/mcp`, and wants it listed as a Claude connector.

**The URL option.** The submission portal's **Connection** step offers three choices. **Universal URL** assumes that all users share one URL. **Multiple URLs** is a fixed, labeled list that users pick from, which suits a handful of regions. **URL pattern** has each user enter their own URL, so the vendor selects it.

**The pattern.** The vendor supplies an anchored regular expression that every customer's URL must match:

```text
^https://[a-z0-9-]+\.mcp\.example\.com/mcp$
```

Claude accepts an entered URL only if it matches. The host portion is written in lowercase, because Claude lowercases the host of the entered URL before checking it.

**The schedule.** A URL pattern falls under **Users connect to different URLs**. It is allowed in a new submission, but review takes longer, and the listing can't be published until it has the **Verified** label.

**The authentication type.** For a URL pattern, the order of preference is:

1. A Client ID Metadata Document (CIMD), for which every customer's authorization server must advertise both CIMD values.
2. Dynamic Client Registration (DCR), for which every customer's authorization server must expose a `registration_endpoint`.
3. Credentials entered at connection time, if the servers support neither. Each customer then creates an OAuth client for Claude themselves.

This vendor's authorization servers have no DCR, so CIMD is the recommended path. The vendor confirms that each customer's metadata has `"client_id_metadata_document_supported": true` and lists `"none"` in `token_endpoint_auth_methods_supported`. For a customer missing either value, Claude normally falls back to DCR, which needs a `registration_endpoint`.